A managed IT provider looks after two client companies, a dental group and an architecture practice, and wants a single tool that administers Claude in each client's Slack. The developer drafts a dropdown that would put the chosen client into every request, perhaps through the `anthropic-workspace-id` header.

That design doesn't match the Claude Tag API, the beta that manages Claude Tag in Slack for Claude Enterprise organizations only. No request names an organization. Each one acts on the organization that its Enterprise Admin API key belongs to, and the key must belong to that organization as a whole.

The workspace header can't act as a selector either. The API ignores `anthropic-workspace-id`, because nothing in Claude Tag belongs to a Claude Platform workspace.

The dropdown should therefore choose which key goes into `x-api-key`, with one key created by each client's primary owner in claude.ai.